**My manager's logic: fewer allowed output tokens means smaller bills, so drop `max_tokens` hard. Sounds airtight. Is it?**

It holds per attempt and fails per result. The number that matters on the Claude API is cost per solved task. In Anthropic's coding runs, a tight `max_tokens` cap cut off a large share of attempts, and few of those truncated attempts were solved. Each attempt did spend less, but solves fell in proportion, so cost per solved task did not improve. The model can't see the cap and doesn't become more concise because of it; it just gets stopped. To reduce output, specify the response shape in the prompt for visible text and adjust the effort parameter for reasoning.